**Client authentication history in the Claude Console**

**Client authentication history** is part of your OAuth app in the Claude Console. It says which check failed when the pushed authorization request (PAR) or token endpoint of Claude Platform OAuth (beta) returns `invalid_client`, the error for an unknown client ID or a rejected client assertion (the short-lived JWT your identity provider signs). The revocation endpoint isn't recorded there. For an `invalid_client` from `/v1/oauth/revoke`, compare your client assertion with the required claims yourself.